**An MCP server is absent or won't start over SSH in Claude Desktop**

An MCP server that you defined in `claude_desktop_config.json` may not appear in a Claude Desktop SSH session, or it may fail to start in that session. The explanation is in the server's status line, which you read by selecting the server in the **MCP servers** dialog. To bring up that dialog, type `/mcp` in the prompt box.